Forty plugin names look unfamiliar to the platform engineer at a furniture retailer, whose pipeline publishes only twelve. A draft pull request removes everything that the pipeline does not recognize.

That rule is dangerous. The inventory in the Claude Enterprise Plugins API includes plugins that members and administrators add in claude.ai, and a delete takes a plugin from them permanently. The script should delete only what it can prove is its own. The proof is `created_by`: it must be an `api_actor` whose `api_key_id` is one of the pipeline's keys. Any other value, including `null`, proves nothing. In Python:

```python
client = anthropic.Anthropic()
pipeline_keys = {"apikey_01Nq9vN6rT2zH7uW4bX5mR8s"}

plugin = client.organization.plugins.retrieve("plugin_01Hq3vX8kZcN2mB7pR4tY9wL")
creator = plugin.created_by
ours = (
    creator is not None
    and creator.type == "api_actor"
    and creator.api_key_id in pipeline_keys
)
```

Each version's `created_by` needs the same check before an automated delete.